**How do I tell Claude Code's auto mode which repos and domains belong to us, without each developer setting it up?**

Deliver an `autoMode` block through server-managed settings, the JSON configuration that an Owner on a Claude for Teams or Claude for Enterprise plan enters in the claude.ai console. The block configures the auto mode classifier so that it knows which repos, buckets and domains your organization trusts.

What you put in `autoMode` affects what the classifier blocks, so be careful with the entries. The `environment`, `allow`, `soft_deny` and `hard_deny` fields come with important warnings. Read the "Configure auto mode" page of the Claude Code documentation for those warnings before you save the block.